# The API prompt cache beneath Claude Code: isolation boundaries

The API cache that Claude Code relies on has a wider scope than Claude Code's effective limit of one machine and directory. Its boundaries are organizational: caches are isolated between organizations, and on some providers also between workspaces inside an organization. Inside those limits, sharing is conditional. Two requests use the same cache only if their model, speed, and prefix (the start of the request) all match.